Five minutes, or `300000` milliseconds, is how long Claude Code waits by default before it refreshes the headers that come from `customHeadersHelper`. To refresh on a shorter or longer interval, give a different number of milliseconds to `CLAUDE_CODE_CUSTOM_HEADERS_HELPER_TTL_MS`, a variable that Claude Code supports from v2.1.341. This `~/.claude/settings.json` entry sets ten minutes every time `claude` runs:

```json
{
  "env": {
    "CLAUDE_CODE_CUSTOM_HEADERS_HELPER_TTL_MS": "600000"
  }
}
```